**Since a Claude message thread never touches disk, it must qualify for zero data retention. Correct?**

Not correct. Message threads, the Messages API beta (header `message-threads-2026-08-12`) that holds a conversation on the server between turns, are not eligible for zero data retention (ZDR). You are right about the storage: a thread is never written to durable storage. Its contents, meaning the conversation, the system prompt and the tools, are held in memory and encrypted under a server-managed key. They are deleted no more than 1 hour after the thread was last used. The ineligibility is confined to threads themselves, and using them has no effect on your use of other features that are ZDR eligible.